**Writing boundary tests for a consistency-proof client. If the latest checkpoint has tree size 1207, what should each input do?**

For `GET /v1/compliance/transparency_log/consistency` in the Compliance API, part of the Access Transparency transparency log (beta), `from` is a required integer: the tree size of the earlier checkpoint you hold. Its valid range starts at 1 and ends at the latest checkpoint's tree size, both ends included.

| `from` | Result when the latest tree size is 1207 |
| --- | --- |
| `0` | `400` |
| `1` through `1206` | A proof extending to the latest checkpoint |
| `1207` | The empty proof |
| `1208` or more | `400` |

The upper bound follows the latest published checkpoint, so it rises as the log grows. The endpoint has one other parameter, the optional string `organization_id`.